# The Browser pane as a general web browser

Claude Code in the Claude Desktop app lives in the **Code** tab, and that tab includes a Browser pane. Besides showing your running app, the pane is a tabbed browser, so documentation, an issue tracker or any other site can sit next to the app you are building. Press **Cmd+Shift+B** on macOS or **Ctrl+Shift+B** on Windows to open it, or select **Browser**. Signing in to sites works in the pane, including popup flows such as Google OAuth.

**Where chat links open.** On your first click of an external link in the chat, Desktop shows a dialog that asks whether links should open in the Browser pane or in your default browser. You can change the answer later with **Open links in built-in browser** in the pane's **⋯** menu. When that item is missing from the menu, look under **More settings** in the same menu. To send a link directly to your default browser, **Cmd**-click it on macOS or **Ctrl**-click it on Windows.

**What Claude can do there.** Claude reads and interacts with external pages through the same tools it uses to verify your app. Two additional safety checks apply to external pages. When auto mode is available for the session, its safety classifiers review Claude's write actions, and a permission card can ask you to approve a new site before Claude uses it. In an SSH session, Claude doesn't have the Browser pane's tools.

**Whose identity the pane carries.** The pane's browser profile is separate from your personal browser. That makes it suited to building and testing your app and to sites that don't need your identity. For work where Claude should act as you in your logged-in sessions, use the Claude in Chrome extension, which shares your browser's login state.